Midway through a Claude Code session on a jewelry shop's assistant, a developer wants to know how product cards ought to be shown in the chat and how prompt caching should be arranged. None of the slash commands in the Claude for commerce plugin seems to match a design question like that.

No command is needed. Alongside its four commands, the Claude Code plugin that ships with the open-source Claude for commerce blueprint carries six skills, and each one loads whenever the Claude Code conversation matches it. Their subjects are:

- the architecture
- prompt caching
- UI as tools
- trust and safety
- evals
- merchant operations

With the plugin installed, the developer simply asks, and the skills that match the question load. These six belong to the plugin and are separate from the five skills that each of the blueprint's shopping and merchant agents has.